When an Opus-based assistant has to run on Amazon Bedrock or Microsoft Foundry (hosted on Azure) and still send thinking blocks back after an API-written summary, the version number decides whether it is supported. Those two platforms list a single Opus model for the compaction and preserved thinking beta, and Claude Opus 5.6 is not it. The one they list is Claude Opus 5.5, which is also supported on the Claude API, Google Cloud (Google managed), Anthropic-hosted Foundry and Claude Platform on AWS.